A drone-mapping company has a `plan_survey_flight` function that takes overlap, altitude and boundary values, and the developer has attached sample inputs to show the expected form. The catalogue has since grown, and this function should load only when needed. The plan is to paste the samples into the system prompt in case late loading drops them.

That workaround is unnecessary. On the Claude API, tool use examples (sample inputs supplied in a tool's `input_examples` field) work with the tool search tool, the feature that lets Claude find tools on demand. The definition can carry both `input_examples` and `defer_loading: true`. When a supported model such as `claude-opus-4-7` discovers the deferred tool, the API expands its `input_examples` along with its definition.

The full definition, examples included, is still sent in the `tools` array on every request, because `defer_loading` governs what enters the context window, not what is sent.